**Evidence that a round is complete**

The exit of a background eval runner triggers a notification, but the reliable evidence of a full `/claude-api hillclimb` round on a Claude-powered app sits on disk. Two checks come before believing the notification. One compares the number of result rows with the case count N multiplied by the repetition count R. The other confirms that the summary file was written. The rows are in `vN/results.jsonl`, and the summary is `vN/summary.json`.